# Questions and answers: how information reaches a Claude Code skill

These answers follow the skills reference in the claude-code-setup plugin (anthropics/claude-plugins-official). A skill is defined in `.claude/skills/<name>/SKILL.md`, and users invoke it with `/skill-name`.

**How does a skill receive what the user types after its name?**
The `$ARGUMENTS` placeholder carries it. All arguments arrive as a single string, so `/deploy staging` gives `$ARGUMENTS` the value "staging".

**What happens when a skill never mentions `$ARGUMENTS`?**
The user's arguments are appended to the skill as `ARGUMENTS: <value>`.

**Is there a sample skill without the placeholder?**
The `setup-dev` skill, which onboards new developers, has none:

```yaml
---
name: setup-dev
description: Set up development environment for new contributors
disable-model-invocation: true
---

Set up development environment:

1. Check prerequisites: `bash scripts/check-prerequisites.sh`
2. Install dependencies: `npm install`
3. Copy environment template: `cp .env.example .env`
4. Set up database: `npm run db:setup`
5. Verify setup: `npm test`

Report any issues encountered.
```

The script `check-prerequisites.sh` is bundled in the skill's `scripts/` folder, and `disable-model-invocation: true` means that only the user can invoke the skill.

**How can a skill include live data that the user did not type?**
Dynamic context injection handles this. An exclamation mark placed before a shell command in backticks injects live data before the skill runs:

```yaml
## Current State
- Branch: !`git branch --show-current`
- Status: !`git status --short`
```

These two lines supply the current branch and the status of the working tree.

**Do the commands in `setup-dev` use injection?**
They do not, since they carry no exclamation mark. They are steps that the skill tells Claude to carry out, from the prerequisite check through `npm test`, followed by a report of any issues.